After a refactor, a car-sharing service's shared HTTP wrapper began appending a tracking parameter to every URL, and its calls for Anthropic's signed access records started failing with `400`. The Access Transparency transparency log (beta) rejects unknown query parameters, as well as invalid values for an endpoint's own parameters.

If removing the extra parameter does not help, the other triggers for `400` on these endpoints are:

- an `anthropic-version` value that is empty or not an available version;
- an `organization_id` that is malformed, or left out when using a parent-organization key;
- the Compliance API not being enabled;
- the Compliance API being enabled for your organization but not for its parent, while the key covers the whole parent organization.